Code that turns thinking off with the `"disabled"` type needs a change before it can target Claude Sonnet 5.5 on the Claude API. Without it, a 400 error comes back, opening with `To turn thinking off on this model, send "thinking": {"type": "between_tools"} instead of {"type": "disabled"}`. Keep effort no higher than `high` and swap in the type this model uses:

```json
{"thinking": {"type": "between_tools"}}
```